**Design note: cost and latency telemetry for a service built on the Claude Agent SDK for TypeScript**

**Goal.** Record what each request cost, which model served it and when things happened, across several hosts.

**Pricing lookup.** A result message contains `modelUsage`, a set of per-model entries that include `costUSD`. Version 0.3.218 added `canonicalModel` and `provider` to each entry so that downstream billing can find the correct rate table for `costUSD`. The billing job keys its lookup on those two fields.

**Subagent models.** The model requested for a subagent may not be the one it finishes on. As of 0.3.212, the output of the Agent tool included the resolved model when a mid-turn model swap changed the subagent's model. The service stores that value whenever it appears.

**Latency across hosts.** Version 0.3.216 gave the success result message two fields for cross-host request-latency correlation: `user_message_uuid` and `request_sent_wall_ms`. Both are optional, and they were added to the success result specifically, so the matching columns accept empty values.

**Message times.** Version 0.3.211 added `timestamp`, an ISO-8601 value, to `SDKAssistantMessage` in the live stream, matching `SDKUserMessage`. Older emitters leave it out, and consumers should then use the time of receipt:

```ts
const receivedAt = new Date().toISOString();
const at = assistantMessage.timestamp ?? receivedAt;
```

**Version floor.** Version 0.3.218 is the first that includes all four additions.